A DevOps tool lets Claude search a customer's deployment scripts by meaning. The team wants 256 numbers per vector instead of 1024 and assumes every script must be embedded again.

Its vectors come from `voyage-code-4` by Voyage AI, a third-party provider (Anthropic has no embedding model). Models with multiple output dimensions, like this one, produce Matryoshka embeddings: coarse-to-fine representations inside a single vector. That allows two routes to shorter vectors.

For new scripts, pass `output_dimension`, as in this Python call with the `voyageai` package:

```python
import voyageai

vo = voyageai.Client()
scripts = ["Sample text 1", "Sample text 2"]
embd = vo.embed(
    scripts, model="voyage-code-4", input_type="document", output_dimension=256
).embeddings
```

For vectors already in storage, keep the first 256 dimensions of each one and then normalize it again by dividing it by its Euclidean norm. The second step is required after truncation.